Sofia's batch job runs for about two hours, and she wants its Anthropic access token to last that long. She is unsure what range is allowed and whether she will get the full time.

In the public beta Anthropic Terraform provider, `token_lifetime_seconds` on `anthropic_federation_rule` sets the lifetime of access tokens minted via the rule. It accepts 60 to 86400 and defaults to 3600 (1 hour):

```terraform
token_lifetime_seconds = 7200
```

The setting is an upper limit. Minted tokens are capped at `max(60, min(this value, 2 × remaining assertion validity))` seconds, where the assertion is the identity token presented for exchange. With 300 seconds of validity left, Sofia's token is capped at 600 seconds. With 20 seconds left, the cap is 60. Removing the argument from the configuration later keeps the current value.